`.page-header` is the header component that opens every HTML artifact under the style guide of Anthropic's Small Business plugin. It carries the business name (or the plugin name if no business name is known yet), the page's job in one line, and when the page was generated. The guide allows no hero and no illustration.

```html
<header class="page-header">
  <div class="brand-mark">RM</div>
  <div>
    <h1>Cash Flow Snapshot</h1>
    <p class="meta">Ridgeline Mechanical · Generated Aug 21, 2026</p>
  </div>
</header>
```